During Google sign-in in Claude Desktop on 3P, the account chooser can arrive already filled in and send the person on to the organization's federated identity provider. One managed value can serve many users, because `{username}` inside it is replaced by the OS login name. The key that carries this value is `inferenceVertexOAuthLoginHint` ("Google OAuth login hint"), a string supported since 1.12603.0.